**From CVP approval to an "Active" tier on an Enterprise plan**

Approval alone does not give an Enterprise security team its new cyber capabilities. Someone with the Owner or Primary Owner role has to connect the approved tier to a role, either existing or newly named, and add the right groups to it. After reviewing the total, that person confirms with "Give access" and checks for the status "Active." To see the people covered, they click the tier name. All of this happens in Claude Enterprise under Organization settings > Programs, where Cyber Verification Program tiers are assigned.